Budgets, effort, model choice and multi-model architectures all exchange cost for intelligence on the Claude API, so a project with nothing testing its LLM outputs cannot know whether a smaller bill hides worse results. Such changes are put on hold and the developer is asked what check they can provide, while free wins like prompt caching remain safe to propose. The missing piece is the quality bar: an eval, test suite or outcome check.